**I've got three things for an invoicing Agent Skill: tone advice, a totals check that must give the same result every time, and a table schema. Same file format for all?**

Split them, since each type of bundled content in an Agent Skill is good at something different. The tone advice calls for judgment, so write it as instructions in Markdown, the type suited to flexible guidance. The totals check needs reliability, so make it code: an executable script, which Claude runs with bash and which gives you a deterministic operation. The table schema is something to consult, so bundle it as a resource, the type meant for factual lookup.

The mapping to remember is instructions for flexibility, code for reliability and resources for facts. Reference all three from `SKILL.md` so Claude can find them.